**Why Anthropic taxes Japanese customers**

Overseas companies that provide digital services to Japanese customers are legally required to tax those customers. Anthropic falls under that obligation, which explains the 10% Japanese consumption tax (JCT) added to its plan prices starting April 1, 2026. The charge comes from a legal requirement that Anthropic complies with, and the law that sets it is Japan's Consumption Tax Act.